**A pairing conversation: getting files into and out of a Managed Agents session (PHP)**

**Ines:** My Claude Managed Agents session is already running, and I forgot to mount the second spreadsheet. Do I start over?

**Tomas:** No. Once it is uploaded and you have `$file`, the PHP SDK can attach it to the open session. You get back a resource, the record of that attachment, with an ID like "sesrsc_01ABC...".

```php
$resource = $client->beta->sessions->resources->add($session->id, type: 'file', fileID: $file->id);
```

**Ines:** How can I see everything that is attached now?

**Tomas:** List the session's resources and walk `->data`. Every entry has a `type`, but those of type `memory_store` come without an `id`. Skip them before you print one.

```php
$listed = $client->beta->sessions->resources->list($session->id);
foreach ($listed->data as $entry) {
    if ($entry->type === 'memory_store') continue;
    echo "{$entry->id} {$entry->type}\n";
}
```

**Ines:** And to pull a file from the session onto my machine, I use that same list?

**Tomas:** That is a separate pair of calls on `$client->beta->files`. Pass the session ID as `scopeID` and include the `managed-agents-2026-04-01` beta, then hand a file's ID to `download`.

```php
$files = $client->beta->files->list(
    scopeID: $session->id,
    betas: ['managed-agents-2026-04-01'],
);
$content = $client->beta->files->download($files->data[0]->id);
file_put_contents('output.txt', $content);
```

**Ines:** So `download` takes an ID from the file listing, and the `sesrsc_` ID belongs with the resource calls.

**Tomas:** Right. The example saves only the first entry, so loop over `$files->data` when you want more.